**`parsed_output` at `schema_enforcement_failed`**

`parsed_output`, in the Claude Python and TypeScript SDK helpers for structured outputs, is `null` (`None` in Python) when a `schema_enforcement_failed` response has no `text` block in `content`. Check the stop reason before you read it. Models later than Claude 5.5 can return this stop reason when output misses its schema. In the same situation, a stream helper's final message can end with a `tool_use` block whose `input` is incomplete.